`--append-system-prompt` is the Claude Code flag for instructions you want at the system prompt level. This differs from CLAUDE.md, whose content arrives as a user message after the system prompt. You supply the flag when you launch Claude Code, which makes it a better fit for scripts and automation than for interactive use.